**Quick check for my notes: ZDR and HIPAA for fast mode. Both, one, or neither?**

Both, with a caveat on one of them. Fast mode is the Claude Platform option that delivers up to 2.5x higher output tokens per second at premium pricing on select models. It is eligible for zero data retention (ZDR) and eligible for HIPAA readiness. The caveat belongs to the ZDR side, where restrictions apply to Covered Models, so find out whether your model is one of them before you record it as unrestricted.

For your notes, the endpoint that this data handling applies to is the Messages API endpoint, `/v1/messages`, called with `speed: "fast"`.